**Comparison: `Edit` versus `Edit(*)` in Claude Code allow rules**

Claude Code permission rules are written as `Tool` or `Tool(specifier)`. A bare name matches all uses of the tool, so `Read` matches every `Read` call, `Bash` every Bash command, and `WebFetch` every fetch request. For the file tools, adding `(*)` to an allow rule changes how far the pre-approval reaches.

| Allow rule | Where the tool is pre-approved |
| :- | :- |
| `Edit(*)`, `Write(*)`, `NotebookEdit(*)` | In the working directories only |
| Bare name, such as `Edit` or `Read` | Outside the working directories as well |

The bare form has limits of its own. Some calls remain without pre-approval, including writes to protected paths such as `.git` and `.claude` and reads from network paths. Write the bare name separately for each tool you want to cover.

A `Read(*)` rule may trigger a startup warning saying that it `adds nothing to Read's default`. When you see that warning, the rule can be removed from the settings file.

The `(*)` form shouldn't be treated as a fence around the working directories. Claude Code versions earlier than v2.1.317 read a file-tool `(*)` allow rule as the bare name, which pre-approves outside paths too. Later versions can behave the same way if Anthropic turns the working-directory limit off. To keep file tools confined, block file-tool reads and writes outside the working directories.